**Q: Can I get raw Claude survey responses into a spreadsheet? What columns should I expect?**

Yes, every survey can be exported as a CSV file from Analytics > Surveys. Each response takes up one row. That row holds the submission time, the user's email, the user's group, and the surface where they answered (Cowork or chat), plus one column for each question. For multi-select questions, the chosen answers are separated by semicolons, so split on that character when you analyze them. Because the email is included, exported answers are tied to individual users. Surveys are in beta for Claude Enterprise plans, and organizations with customer-managed encryption keys (CMEK) can't use them during the beta.